**Messages API and Managed Agents compared: OpenTelemetry API tracing**

With API tracing, Claude Platform emits OpenTelemetry spans for model requests and tool use and sends them to an OTLP endpoint that you register as a destination. The Messages API and Claude Managed Agents both support it. They match on availability and MCP support, and they differ on data retention.

| | Messages API | Managed Agents |
| --- | --- | --- |
| API tracing status | Available | Available |
| Models | All | All |
| Trace context passed to MCP servers | Through its MCP connector | Through its MCP connector |
| Zero data retention (ZDR) | Eligible on `/v1/messages`; restrictions apply to Covered Models | Not eligible |

**Platforms.** The availability shown holds on the Claude API, on Claude Platform on AWS, and on Claude Models on Google Cloud (Anthropic managed). The choice of model doesn't determine whether tracing is offered.

**MCP servers.** A server connected through either product's MCP connector can attach its spans beneath the API's spans. The link is the W3C `traceparent` found in `params._meta` of requests such as `tools/call`. For a `tools/call` request, that value refers to the MCP client span, the API's span for its side of the call.

**Retention.** Spans take on the ZDR eligibility of whichever feature generates them. The statement that API tracing is ZDR eligible therefore has to be read per product: it applies to `/v1/messages`, subject to the Covered Models restrictions, and it doesn't extend to Managed Agents sessions.